**Q: Added Anthropic's IPs to our default-deny vault. Network work done?**

Not quite, because your own machine needs access as well. When the Azure Key Vault for a Claude customer-managed encryption key (CMEK) has its network default action (`properties.networkAcls.defaultAction`) set to `"Deny"`, two parties have to get through:

1. **Anthropic:** its outbound IP addresses must be listed in the vault's `ipRules`. You've covered this one.
2. **You:** the `az keyvault key` commands used in setup, such as `az keyvault key create`, must run from an address that the vault allows.

Public network access must also remain `"Enabled"`, as private endpoints aren't supported.